**Worked example: pulling a supplier agreement from Gmail**

This example follows the instructions that the contract-review skill in Anthropic's Small Business plugin gives Claude for fetching a contract from email. Suppose a shop owner with Gmail connected writes, "A supplier emailed me an agreement last week. Can you review it?"

*Step 1: search.* The skill has Claude call `search_threads`, a tool of the Gmail MCP connector, with a query that targets recent messages with attachments:

```
Query: "has:attachment (contract OR agreement OR NDA OR MSA OR SOW) newer_than:14d"
```

An agreement sent last week falls inside the 14-day window that `newer_than:14d` sets.

*Step 2: list the candidates.* Imagine that three emails match: the supplier's agreement, an NDA from a consultant, and a lease agreement from a landlord. When multiple candidates match, the skill calls for a short list that gives the subject, sender and date of each one.

*Step 3: confirm.* Claude is to ask the owner which email is meant, and to ask before downloading. Here the owner picks the supplier's message.

*Step 4: fetch and read.* Once the choice is confirmed, the instruction is to use a second connector tool, `get_thread`, to retrieve the full thread. Claude then locates the attachment within that thread and reads it.

The two tools play different roles in this sequence. `search_threads` produces candidates, and `get_thread` retrieves the whole thread for the one the owner chose. The owner's confirmation sits between the two calls.